A small consultancy has inherited an aging point-of-sale codebase. Its lead wants a Python script in which `claude-opus-5-6` reasons carefully about a cleanup plan while pacing the whole job to about 64,000 tokens.

Two `output_config` settings on the Claude API cover this. `effort` controls how thoroughly the model reasons about each step. `task_budget`, from the beta task budgets feature, is an advisory token budget for the full agentic loop and needs the `task-budgets-2026-03-13` header. The Python SDK request streams the response and then collects the final message:

```python
client = anthropic.Anthropic()

with client.beta.messages.stream(
    model="claude-opus-5-6",
    max_tokens=128000,
    output_config={
        "effort": "high",
        "task_budget": {"type": "tokens", "total": 64000},
    },
    messages=[
        {"role": "user", "content": "Review the codebase and propose a refactor plan."}
    ],
    betas=["task-budgets-2026-03-13"],
) as stream:
    response = stream.get_final_message()

print(response.usage)
```

The printed `usage` object contains no `task_budget` information, because the countdown is visible only to the model.